An organization's internal knowledge and its expertise in a field can be packaged so that Claude uses them when relevant. A claude.ai user adds such a package in settings, an API developer uploads it through the Skills API, and someone working in Claude Code creates it there. These self-authored packages are the kind of Agent Skills known as custom Skills.